Hannah has an offer call tomorrow morning. She went to add the HR add-on a colleague at another company had recommended, only to find that her IT administrator controls what gets installed and hasn't made it available. She wonders whether she has to wait.

She does not. In Claude Cowork, the Human Resources plugin is optional for building an offer package. When an admin manages plugins and this one isn't available yet, the step can be skipped, because the prompt works without it. Hannah puts her offer template, candidate summary, comp approval, and benefits one-pager in a folder, gives Claude access in the Claude desktop app, and sends:

```
Put together the offer package for our finalist. Fill out the offer fields for my review, draft a warm email to the candidate that sets up the call, and build a short HTML presentation I can screenshare on the offer call covering the role, the numbers, and why we're excited about them.
```